When most expected labels in a classification eval belong to one class, a system that gives the same prediction every time can appear much stronger than it is. Publishing the majority-class baseline (the result of always choosing the most frequent label) next to model scores makes that skew visible. Anthropic's eval-audit-and-sweep skill recommends this in its Phase 1 audit checklist, `references/audit.md` in the cwc-workshops repository, where the check on label distribution is called "class balance."